**Troubleshooting: errors from MCP connector requests**

The MCP connector (beta) lets Claude call tools on a remote MCP server from the Messages API. A request lists servers in `mcp_servers` and refers to them from `mcp_toolset` entries in `tools`. Three causes of rejected requests are worth checking, and the timing of the failure helps to separate them.

*The first request fails validation.* Look at `tools`. Declaring a server in `mcp_servers` without an `mcp_toolset` entry is rejected. Confirm that every server is referenced by one toolset, neither zero nor two, and that each `mcp_server_name` is the same string as a server's `name`.

*The names match, yet the API returns a 400.* Inspect the characters. On Claude Opus 5.6 and Claude Sonnet 5.6, a name containing anything besides ASCII letters, digits, hyphens and underscores can produce a 400. Rename `sales data` to `sales-data` in both places, and keep names short.

*Early turns succeed and a later turn returns a 400.* The server may have changed its tools during the conversation. Claude Opus 5.6, Claude Sonnet 5.6, Claude Fable 5.2 and Claude Mythos 5.2 count such a change as an edit to the conversation history. The fix is to pin the tool list: replace the beta `mcp-client-2025-11-20` with `mcp-client-2026-09-15` on every request, and return each assistant message exactly as received, with its `mcp_tool_listing` blocks intact. That beta is offered on the Claude API and Claude Models on Google Cloud (Anthropic managed).

*After pinning, code that reads the response picks up the wrong block.* Any code that reads `content[0]` has to skip the `mcp_tool_listing` blocks.